# Practice problems: find A, B and C

When a Claude API request combines 1-hour and 5-minute prompt cache breakpoints (blocks marked with `cache_control`), billing follows three token positions:

- `A`: the last cache hit, or 0 without hits. Billed as cache reads.
- `B`: the last 1-hour block after `A`, or `A` itself if there is none. `B - A` is billed as 1-hour writes.
- `C`: the last `cache_control` block. `C - B` is billed as 5-minute writes.

Every problem uses a prompt with 1-hour breakpoints at tokens 6,000 and 15,000 and a 5-minute breakpoint at 17,500.

**Problem 1.** Only the breakpoint at 6,000 hits, on an entry cached for 1 hour.
*Answer:* `A` = 6,000, `B` = 15,000, `C` = 17,500. The charge is 6,000 reads, 9,000 1-hour writes and 2,500 5-minute writes. `B` and `C` both exceed `A`, and any such position is necessarily a miss.

**Problem 2.** Nothing hits.
*Answer:* `A` is zero, so there are no cache reads. The request writes 15,000 tokens at the 1-hour rate and 2,500 at the 5-minute rate.

**Problem 3.** The 1-hour breakpoints miss, but the final 5-minute breakpoint hits.
*Answer:* All three positions meet at 17,500, and the whole cached prefix is billed as a read.

**Problem 4.** The only hit is at 6,000, on an entry that an earlier request cached with a 5-minute TTL. The 1-hour block at 15,000 misses.
*Answer:* That hit is disregarded, because a 1-hour miss follows it. `A` is 0 and the bill matches Problem 2.